**Establishing that a participant has the condition under study**

To pin down that an enrollee actually has the target condition, a protocol can say how it was confirmed, how advanced it must be and, where relevant, how long it has lasted. Claude handles this in two or three inclusion criteria: confirmation by histology, imaging or clinical criteria under a named staging system; a stage or severity requirement, with measurable disease spelled out if applicable; and disease duration if it matters. The clinical-trial-protocol skill in anthropics/healthcare, Anthropic's GitHub repository, calls this group Diagnostic/Disease Criteria.